**Do Bitbucket SSH clones still report a different repository URL in Claude Code?**

*I remember that Claude Code's repository attributes split our Bitbucket Cloud repos in two: remotes on `ssh.bitbucket.org` came through under that host with no provider. I assume I still need a workaround in my dashboards?*

Only for older versions. Before v2.1.335, an `origin` remote on `ssh.bitbucket.org` gave a `vcs.repository.url.full` value with the host `ssh.bitbucket.org`, and `vcs.provider.name` was left off the telemetry. From v2.1.335, Claude Code yields identical `vcs.*` values for a Bitbucket Cloud remote on `ssh.bitbucket.org` and one on `bitbucket.org`, despite the different hosts. These attributes appear on OpenTelemetry metrics and events when `OTEL_METRICS_INCLUDE_REPOSITORY=true` is set. If some developers run a version earlier than v2.1.335, their sessions keep reporting the old form.